An empty tool result in the Claude Agent SDK workshop (anthropics/agent-sdk-workshop, Python) can mean that the mock JSON behind the tool is absent. A missing file causes no crash there, only a result with nothing in it. An author building a breakout, one of the workshop's agent-assembly exercises, can therefore leave out some data and still run the agent. This follows from a rule applied across all tool categories, the groups of tools attendees choose from: their data files are optional.